System prompt editing and tool selection are two controls that end customers must not have in a non-promptable Claude offering. Non-promptable means that the product enforces limits on what end customers can send, what they can see, or both. Under the guardrail of writing every instruction yourself, the builder sets the system prompt and decides which tools Claude uses, and neither is exposed to end customers, even as an option.